**Q: We pull our organization's audit trail from Claude's Compliance API. When someone changes an organization setting, how do I tell which setting it was and what it changed from?**

Call `GET /v1/compliance/activities` and look for activities whose `type` is `claude_organization_settings_updated`. Each one carries an `updates` array, and every entry in that array describes one changed setting. The entry's own `type` field names the setting, for example `web_search_enabled` or `members_limit`. Normally `current_value` holds the value immediately after the change and `previous_value` holds the value immediately before it.

Both value fields are optional and nullable, so your parser should handle a missing or null value. One known exception is `members_bulk_seat_tier_assignment`, which leaves `previous_value` unpopulated.